The primary thread is the part of a multiagent Claude Managed Agents session that the terminal view of `ant beta:sessions connect` (`ant` CLI 1.32.0 or later) follows. It includes the messages passed between the agent that the session runs and the agents it delegates to, so delegation exchanges do appear in the terminal. The session's other threads do not. The browser viewer opened by `--web` follows every thread.

```bash
ant beta:sessions connect sesn_011CZkZAtmR3yMPDzynEDxu7 --web
```